**Q: New to this. I just generated a Claude API key in the Claude Console. Where am I supposed to put it?**

Save it somewhere secure. The example Anthropic gives is a secrets management system, meaning a tool built to hold credentials such as API keys. Make sure to do this whenever you generate a key with the "Create key" button at platform.claude.com/settings/keys, including when the new key replaces one you revoked over a suspected compromise. One place to avoid is version control, so keep the key out of your code repository. If you ever suspect the key may be compromised, revoke it immediately from that same Claude Console page.